**The Plugins page in Claude**

The Plugins page is a single page in Claude that now replaces three separate tabs: Skills, Connectors, and Plugins. Anthropic's Claude changelog names four plans on which the replacement applies, and they are Free, Pro, Max, and Ultra. On those plans, the one page stands where the three tabs used to be.